**Q: I'd rather run Zoom audio through Deepgram than use Zoom's own transcript. How does the Zoom plugin's example wire that up?**

The AI Integration guide in the Zoom plugin (partner-built folder of Anthropic's knowledge-work-plugins repository) does it in three parts. It creates a live Deepgram transcriber with punctuation and interim results turned on and the language set to `en-US`. It forwards every audio chunk from RTMS, which provides real-time media access, using `transcriber.send()`. Then, on the `transcriptReceived` event, it reads the text from `data.channel.alternatives[0].transcript`.

```javascript
const deepgram = new Deepgram(DEEPGRAM_KEY);
const transcriber = deepgram.transcription.live({
  punctuate: true,
  interim_results: true,
  language: 'en-US'
});

rtmsClient.on('audio', (audioChunk) => {
  transcriber.send(audioChunk);
});

transcriber.on('transcriptReceived', (data) => {
  const transcript = data.channel.alternatives[0].transcript;
  processTranscript(transcript);
});
```